Two people at a research institute are at different stages with AI. The head of a chemistry group has not adopted any tool and is deciding whether to try one. The IT program manager already runs a deployment in one department and must extend it to others. They wonder whether a single session could serve them both.

Anthropic addresses its on-demand webinar "Claude for Life Sciences: Accelerating Discovery from Hypothesis to Breakthrough" to both groups: people evaluating AI for their research teams and people scaling existing deployments. According to Anthropic, viewers leave with practical insights on achieving measurable outcomes in four areas, which are drug discovery, experimental design, literature analysis and research efficiency. The group head can watch it as an evaluator, and the program manager as someone scaling up, at https://claude.com/resources/webinars/claude-for-life-sciences.